**Context window for terminal sessions behind the gateway**

*How much context do my developers get when they sign in to our Claude apps gateway from the terminal? And when does compaction kick in?*

Claude Code terminal sessions signed in to the gateway through `/login` use the 1M context window for Opus 4.7 and later, Sonnet 5 and later, Haiku 5.5, and the Fable models.

Sessions don't run to the end of that window by default. They compact near the auto-compact window tuned for the model, which is 400K tokens on these models. These defaults depend on the client version: a developer whose machine runs a Claude Code version before v2.1.334 has to update to get them.